**Worked Example: A Request That Mixes Tool Calls and a Backend Job**

Suppose a developer describes two needs involving Zoom. Team members want to ask Claude questions and have it reach Zoom through tool calls, and a separate backend job must perform the same fixed operations on every run.

This request falls within the design-mcp-workflow skill of the partner-built Zoom plugin in the anthropics/knowledge-work-plugins repository. The skill, whose frontmatter is marked `user-invocable: false`, is for cases in which a user wants Claude or some other MCP-capable client to work with Zoom by tool calls, the MCP approach, instead of only through deterministic API code.

*Classification.* The skill's opening step asks whether the problem is agentic tooling, deterministic automation, or both. The question-answering part is agentic tooling and the fixed job is deterministic automation, so the answer here is both.

*Routing.* A hybrid task goes to two destinations, zoom-mcp and rest-api. Had the developer wanted only the tool-calling part, the task would be MCP-only and would go to zoom-mcp. Had Whiteboard been central to the request, the skill would point Claude to zoom-mcp/whiteboard.

*Checking against known errors.* The skill lists three common mistakes, and each can be tested against this design. The first is using MCP for deterministic backend jobs that should stay in REST, which is avoided by keeping the fixed job on the REST side. The second is treating MCP as a replacement for all API design, and the hybrid route avoids it by keeping rest-api in the plan. The third is ignoring client transport support and auth requirements, so the design should address which transport the team's client supports and what authentication the connection requires.